**Misspellings in the `plugins` field**

The `plugins` field of a `"by_plugin"` marketplace entry (Claude Desktop on 3P, version 20.3155.0 or later) maps plugin names to levels, and a typo has a different result on each side. When Claude Desktop can't read a level, for example because it's misspelled, the plugin is hidden. When the plugin's name is misspelled, the level does nothing and the plugin takes the level of `"*"`, the key for unnamed plugins. **Validate** in the in-app configuration window finds such names.